A web developer, Soraya, is documenting how her company's OAuth apps were first set up. For each app she needs to know where users could be sent after approving it, and whether it was tied to one team's workspace.

Both details are on the `platform_oauth_app_created` activity in the Claude Compliance API feed:

```
GET /v1/compliance/activities?activity_types[]=platform_oauth_app_created
```

The optional `redirect_uris` field is an array of strings listing the URIs that users may be sent back to after they authorize the app. It is empty for an app that uses Apple App Attest, so an empty list is normal for such an app. The optional `workspace_id` field is the tagged ID of the workspace the app is scoped to. It is null or absent when the app is not scoped to a workspace.